**Q: Checking my reading: if the Claude Models API shows web search as supported for a model, that only means some version of the tool works, not all of them?**

Your reading is correct. The `ServerToolsCapability` object in the Claude Models API describes support for the web search and code execution tools. It has an overall `supported` boolean and one entry per tool, `web_search` and `code_execution`, each a `CapabilitySupport` object with its own `supported` boolean.

An entry is true when the model supports at least one version of that tool, and this does not necessarily cover every version. The rule is the same for both tools, so a true `code_execution` entry likewise leaves open whether one particular version of the code execution tool is supported.